Felix added a hook to his Claude Code plugin that should run a formatter after file edits. He has been checking files by eye to guess whether it fired. Its configuration is in `hooks/hooks.json` under the plugin root, where it matches the `PostToolUse` event.

Claude Code's debug log is the place to check a hook, in three steps:

1. Turn on debug logging.
2. Trigger the event the hook matches. For a `PostToolUse` hook like this one, Felix asks Claude to edit a file.
3. Read the debug log.

The second step depends on the hook. One that matches a different event needs an action that triggers that event. If Felix edits the plugin's files mid-session, he runs `/reload-plugins` first so the changes are loaded before he tests.